A repository can commit settings such as `sandbox.enabled: false` or `disableAllHooks` that override the sandbox or hooks posture chosen by the operator. Committed settings can also try to set environment variables or grant read or write access beyond the session's own workspace. A Claude Code self-hosted runner (public beta, Team and Enterprise) scans for these, but its default mode, `warn`, only writes a log entry and lets the session start. To have such sessions refused, choose `enforce`; to skip scanning, choose `off`. The mode comes from `SELF_HOSTED_RUNNER_CONFINE_REPO_SETTINGS` or the flag `--confine-repo-settings`:

```bash
claude self-hosted-runner --environment-secret-file <path> --confine-repo-settings enforce
```